`initial_events` removes one request from starting a Claude Managed Agents (beta) session, which is an agent instance in an environment. This optional array on the create request holds up to 50 events, and they are processed in order. If it contains at least one event, the same call starts the agent loop and the session is created with status `running`. An empty array does none of this: it is treated as though the field were omitted.